# Briefing: what the Canopy agent hands over

**Subject.** Canopy is the JIRA-like project management app specified in prompts/canopy/BUILD_PLAN.md, part of Anthropic's repository anthropics/riv2025-long-horizon-coding-agent-demo, which is archived and no longer maintained. This briefing covers what the coding agent delivers and where its responsibility ends.

**Boundary.** According to the plan, deployment is handled separately through CI/CD. The agent builds the app and does not deploy it.

**Frontend artifact.** One command has to produce clean static output in dist/:

```bash
npm run build
```

The directory holds index.html as the single entry point and an assets/ folder of JS and CSS bundles. Every asset carries a content hash for cache busting. The output has to work when served from any static host, be compatible with single-page application (SPA) routing, handle the browser's back and forward navigation correctly, and have no CORS issues or external dependencies at runtime.

**Size and code quality.** The technical-quality criteria limit build output to under 500KB gzipped, and charts are excluded from that figure. The same criteria call for a clean, modular React architecture, efficient DynamoDB queries with proper global secondary index (GSI) design, and no memory leaks over extended use. Error handling is to be consistent, all async operations need loading states, and UI updates are optimistic where appropriate.

**Infrastructure definition.** In Phase 2a the agent writes an AWS CDK stack containing a single-table DynamoDB table with GSIs, Lambda, an API Gateway HTTP API, an S3 bucket and CloudFront, together with snapshot and fine-grained assertion tests. The check for that phase runs the tests and synthesizes the stack:

```bash
cd infrastructure && npm test && npx cdk synth
```